Three internal MCP (Model Context Protocol) servers sit behind a ski resort's operations assistant: lifts, snowmaking and staffing. The developer has begun sketching a small home-made router to decrypt traffic from Claude and send each call to the right one.

MCP tunnels on Claude Platform, a research preview that requires requesting access, include that piece. The proxy is Anthropic's routing component, and it runs as a container inside the resort's network. It does three jobs:

- It terminates inner TLS, the encrypted session between Anthropic's back end and the proxy.
- It validates that upstream IPs fall within an allowed range. An upstream is an MCP server in the private network that the proxy routes to.
- It routes every request to an upstream MCP server according to hostname.

Each of the resort's three servers is exposed as one subdomain under the tunnel domain, so the hostname identifies the destination.